A site reliability engineer wants a bell and a desktop notification from his Claude Code hook so he can look away during long runs. His script tries to write to the terminal itself, and it fails because the hook has no controlling terminal.

Claude Code 2.1.141 (May 13, 2026) added a field to hook JSON output for this case:

```
terminalSequence
```

The field let hooks emit desktop notifications, window titles, and bells without a controlling terminal. Instead of having the script reach for the terminal, he includes `terminalSequence` in the JSON that the hook outputs. The same field serves if he later wants the hook to change the window title. He needs version 2.1.141 or later, which `claude --version` confirms.